**Pointing to specific parts of a PDF with Claude on Amazon Bedrock**

Research, content extraction, and document analysis workflows benefit when an answer refers to particular parts of the document that it discusses. A developer sending PDFs to Claude on Amazon Bedrock can get that behavior by pairing PDF processing with another feature. That feature is citations, which lets Claude's responses reference specific portions of the PDF that it was given.